**Q: How many images do I need to pull for the programmatic-access MCP tunnel stack on Claude Platform? I count three services.**

Three services, two images. In the Docker Compose file for MCP tunnels (research preview), `setup` and `mcp-proxy` use one digest-pinned image, `us-docker.pkg.dev/anthropic-public-registry/images/mcp-proxy`, while `cloudflared` uses a digest-pinned `cloudflare/cloudflared`. The `setup` service differs from the proxy through its entrypoint, command and profile:

```yaml
setup:
  image: us-docker.pkg.dev/anthropic-public-registry/images/mcp-proxy@sha256:d243d30642d39857a0579e465cb3b9bf3ae7c1141e83143bb6856777a31467a5
  entrypoint: ["/setup"]
  command:
    - init
    - --api-url=https://api.anthropic.com
    - --output=dir:/data
    - --token-version=1
  profiles: ["setup"]
```

You start it with `docker compose run --rm setup`. The optional sample MCP server adds a further service on `python:3.13-slim`.